**How to inventory Claude credentials in a Managed Agents limited sandbox**

Use this procedure when code in a Claude Managed Agents (beta) `limited` cloud sandbox calls the Claude API and you need to know which credentials it relies on and who owns them.

**1. Search everything your sessions use.** That covers files, repositories, agent prompts and deployments. Look for access tokens and other Claude credentials as well as API keys, since they can fail on the restricted calls too.

| Credential type | Strings to search for |
| --- | --- |
| API keys and Claude Code routine tokens | `ANTHROPIC_API_KEY`, `sk-ant-`, `claude_code/routines` |
| Claude API access tokens | `ANTHROPIC_AUTH_TOKEN`, `ANTHROPIC_PROFILE`, `fdrl_` |
| Self-hosted worker credentials | `ANTHROPIC_ENVIRONMENT_KEY`, `ANTHROPIC_WORK_SECRET` |

**2. Check your vault credentials** for API keys from any Claude organization, then trace each key to the sandbox code that calls the Claude API with it.

**3. Set routine tokens aside untested.** Any token your code sends to a `/v1/claude_code/routines/` URL is a Claude Code routine token, and a valid request with it starts a run. Its owner is the claude.ai organization that owns the routine. Either ask the routine's owner for the ID, or switch to that organization and read the Organization ID in claude.ai > Settings > Account.

**4. Identify the owner of every other key.** From outside the sandbox, call the Claude API with the key and read the `anthropic-organization-id` response header.

**5. Compare IDs.** Open Organization settings in the Claude Console and find the Organization ID of the session's organization, the one that runs the session. A mismatch means another organization owns the key, unless that organization is on your trusted organizations list. That exception does not extend to routine tokens, which count as another organization's key even when their organization is trusted.